# The event history as the only record: Managed Agents tool loops in TypeScript

Claude Managed Agents (under `client.beta` in the TypeScript SDK) reports a session's activity as events. When the agent calls a custom tool, the client runs it and sends back the result. Anthropic's reference custom tool loop treats the session's events as the record of what happened and its own memory as a copy that can be rebuilt.

The loop holds four collections. `seen` contains IDs of processed events. `calls` maps IDs to `agent.custom_tool_use`, `agent.tool_use` and `agent.mcp_tool_use` events. `states` holds each call's confirmation result or `"closed"`, and a call missing from it uses its event's `evaluated_permission`. `tasks` holds an `AbortController` per running step.

Every connection discards the first three collections and refills them:

```typescript
const sessions = client.withOptions({ maxRetries: 10 }).beta.sessions;

stream = await sessions.events.stream(session.id);
if ((await sessions.retrieve(session.id)).status === "terminated") break;
seen.clear();
calls.clear();
states.clear();
done = false;
for await (const event of sessions.events.list(session.id)) track(event);
```

The stream opens before the history is listed, so no event falls between the two. An event may then arrive from both sources, and the shared `track` function ignores events without an `id` and IDs already in `seen`.

The loop applies the same principle to its own approvals. Sending a `user.tool_confirmation` with `result: "allow"` does not start the tool. The tool starts once that confirmation appears among the session's events with `processed_at` set. Without that field the confirmation is merely queued, the server can still drop it, and `track` skips it.

Rebuilding has one cost. If the process dies while a tool is running, the history shows an allowed call with no result, and the restarted loop runs it again. Custom tools therefore have to be safe to repeat.